An IT administrator at a hospital network has been asked by the recruiting team to look over a Claude add-on for their hiring system. Before saying anything, she wants to know how broad it is and which kinds of data it touches.

The add-on is the Gem plugin in the Claude marketplace, and its page publishes a tool list for the Gem MCP, the connection between Gem recruiting data and Claude. The list has 24 tools. Their names cover people, applications, jobs, openings, tasks, projects, sequences, metrics, saved reports, dashboards and widgets.

The names also show the range of actions. Many begin with `get_`, such as `get_person` and `get_dashboard`. Others begin with `save_`, `edit_`, `archive_`, `add_`, `delete_` or `query_`, such as `save_project`, `archive_sequence` and `delete_widget`. She can read all 24 under "Tools" at claude.com/marketplace/plugins/gem.